The gap-surfacer skill in Anthropic's claude-for-legal regulatory-legal plugin tells Claude: "Never classify a gap as Overdue on an unverified rule." The 🔴 Overdue label means a binding deadline was missed, and the deadline of an unverified rule may not be binding. A rule is unverified in either of two cases: the upstream policy-diff skill set `status_verified: false`, or the rule is more than 12 months old or past its applicability date with no confirmation that it is current.